A property management firm collects records of Anthropic staff views into one database table and needs to sort rows by whose content was involved. The engineer is deciding which columns can be required.

Access Transparency delivers these records as `anthropic_access` activities on the Compliance API Activity Feed. Each activity has a unique `id`, and several fields say where the content belongs:

- `organization_id` is the organization in tagged format (`org_...`).
- `organization_uuid` is the same organization in UUID format.
- `workspace_id` is the workspace, as a string or null.
- `user_profile_id` is the user profile under which the accessed or preserved content was created, in tagged format (`uprof_...`).

The unique `id` can key the table. The workspace column must allow null. The user profile column must be optional too, because `user_profile_id` is present only when the content was created under a user profile.